**Q: Our collector is multi-tenant and routes on a header like `X-Scope-OrgID`. Where does that go in the Claude Desktop 3P configuration?**

Put it in `otlpHeaders`, the key for routing headers that Claude Desktop on third-party (3P) sends to your OpenTelemetry collector. The value is a JSON object that maps each header name to its value, and you write that object as a JSON string. The object itself looks like this:

```json
{"X-Scope-OrgID":"tenant-a","X-Tenant":"agency"}
```

Keep secrets out of it. The app treats `otlpHeaders` as routing settings, not a credential, and it doesn't encrypt the value on the device. Credentials belong with `otlpHeadersHelper` or `otlpAuthMode`. Users must restart the app after you change `otlpHeaders`, because the key is read at launch.